Testing from her own admin account on a VM, a developer of a museum audio-guide script writer tries to fetch the service's SPIRE token. The service's registration entry exists, yet the command refuses to give her anything.

The SPIFFE Workload API attests whichever process calls it, so who runs `spire-agent api fetch jwt` matters. From an unattested host shell it returns `no identity issued`, the most common failure when verifying SPIFFE Workload Identity Federation for the Claude API.

On VMs and bare metal, she must run the command as the user or process that matches the registration entry's `unix:` selectors. For a Kubernetes registration entry, the command belongs inside a pod that satisfies the entry's selectors and has the agent socket mounted, reached for example with `kubectl exec`. Run from the right place, it returns the JWT-SVID, the signed identity token whose claims she can compare with her federation rule.